**Does reordering custom tips in Claude Code matter?**

*Question:* I keep rearranging the strings in my `spinnerTipsOverride.tips` list. Claude Code tracks which tips it has shown by their text, doesn't it?

*Answer:* No. A plain string gets an id based on its position, along with the defaults of cooldown `0` and priority `0`. Reordering the list therefore resets its show history. To preserve history and cooldown across edits, write the tip as an object with its own `id`:

```json
{
  "spinnerTipsOverride": {
    "tips": [
      { "id": "review-first", "text": "Run /review before opening a PR" }
    ]
  }
}
```

Tip objects require Claude Code v2.1.247 or later and are read from user settings, the `--settings` flag, or managed settings, not from project or local files.